**Cross-conversation learning with the Claude memory tool**

The Claude memory tool (`memory_20250818`) lets Claude write down what it learns and use it in a later conversation. The Claude Cookbook code review demo, written for Claude Sonnet 4.6 and dated May 22, 2025 (memory in beta), showed this in two sessions. In the first, Claude reviewed a threaded web scraper and stored its race-condition pattern: symptom, cause, solution and red flags. In a new conversation, it checked memory first and recognized the same shared-mutable-state bug in this async Python code without re-learning it:

```python
async def fetch_all(self, endpoints):
    for coro in asyncio.as_completed(tasks):
        self.responses.append(await coro)
```